A backend engineer extending an export job is told that it should also pick up files the assistant itself produced during conversations. He has only worked with the routes for files referenced in chat messages and wants to know whether there is a dedicated route for the assistant's own output.

Anthropic's Compliance API has a separate pair of endpoints for Claude-generated files, meaning files the assistant created via tool use. They sit under `generated-files` and use their own path parameter, `claude_gen_file_id`:

```
GET /v1/compliance/apps/chats/generated-files/{claude_gen_file_id}
GET /v1/compliance/apps/chats/generated-files/{claude_gen_file_id}/content
```

The first request returns metadata for the generated file. The second downloads its binary content. His job calls the shorter path when it needs to describe a file and adds `/content` when it needs the actual bytes. These paths are distinct from `/v1/compliance/apps/chats/files/{claude_file_id}`, which serves files referenced in chat messages.